**Q: I heard Anthropic's knowledge-work-plugins sales plugin is useless until you hook up a CRM. True?**

That's mistaken. Every skill in the sales plugin works without any connectors, which are the links to tools such as your CRM, email, calendar, chat or call recorder. You supply the material yourself instead, for example by pasting a transcript or uploading a pipeline export.

The plugin's README also states that with nothing connected, a skill says plainly what it used and what it could not see. That tells you which inputs the output rests on and what was missing.